Marisol runs operations at a landscape architecture firm and holds the Owner role in the firm's Claude organization on the Team plan. She is halfway through getting Claude into the company Slack when the setup page shows a message where she expected the next step, and she is about to start guessing at causes.

The product she is setting up is Claude Tag, which is Claude working in a team's Slack channels, and guessing isn't necessary. The Claude Tag troubleshooting page has a part called Setup errors. It lists every message that setup can show instead of the next step and matches each one to its fix. Marisol looks up the wording she sees and applies the fix beside it. If she left setup after pairing her workspace, she returns to `claude.ai/admin-settings/claude-tag` and clicks **Resume setup** to continue from the next step.